# Timeline of a Zoom Video SDK Session in C++ on Windows

This sequence draws on the video-sdk/windows skill of the partner-built Zoom plugin for Claude (anthropics/knowledge-work-plugins).

**1. Before joining.** The application implements `IZoomVideoSDKDelegate`, the callback interface. Every one of its 70+ pure virtual methods needs a body, even an empty one. The list differs between SDK versions, so the matching `zoom_video_sdk_delegate_interface.h` is the place to check.

**2. At the join.** Audio stays disconnected:

```cpp
session_context.audioOption.connect = false;
session_context.audioOption.mute = true;
```

**3. While running.** Console programs, custom main loops and applications without standard WinMain/WndProc must pump Windows messages themselves on each pass of the loop. GUI applications with WinMain and a standard message loop already do.

```cpp
MSG msg;
while (PeekMessage(&msg, NULL, 0, 0, PM_REMOVE)) {
    TranslateMessage(&msg);
    DispatchMessage(&msg);
}
// Your application logic
Sleep(10);
```

**4. On joining.** Audio connects in the callback. The skill says all official Zoom samples do this, since separating join from audio initialization improves reliability and error handling.

```cpp
void onSessionJoin() override {
    IZoomVideoSDKAudioHelper* audioHelper = video_sdk_obj->getAudioHelper();
    if (audioHelper) {
        audioHelper->startAudio();
    }
}
```

Callbacks execute on SDK threads rather than the main thread. They should avoid heavy operations, never call `cleanup()`, pass data to the UI thread through thread-safe queues and guard shared state with mutexes.

**5. Displaying video.** The application obtains `IZoomVideoSDKCanvas* canvas = user->GetVideoCanvas()`, calls `canvas->subscribeWithView(hwnd, aspect, resolution)` and checks for `ZoomVideoSDKErrors_Success`. Self preview begins from `myself->GetVideoCanvas()`, and remote users follow the same pattern.

**6. When done.** It calls `canvas->unSubscribeWithView(hwnd)`.